With an access token, a refresh token and an OAuth client ID for Notion's MCP server in hand, you can store them for a Claude Managed Agents (beta) agent in a vault, the credential store that Anthropic manages. The refresh token, client ID, token endpoint and its auth method nest under `refresh`, while `mcp_server_url`, `access_token` and `expires_at` sit one level up in `auth`. The resulting JSON is an `mcp_oauth` credential:

```json
{
  "display_name": "Notion (workspace-foo)",
  "auth": {
    "type": "mcp_oauth",
    "mcp_server_url": "https://mcp.notion.com/mcp",
    "access_token": "...",
    "expires_at": "2026-04-02T14:00:00Z",
    "refresh": {
      "refresh_token": "...",
      "client_id": "...",
      "token_endpoint": "https://api.notion.com/v1/oauth/token",
      "token_endpoint_auth": { "type": "none" }
    }
  }
}
```